**Recording the policy applied and how each criterion fared**

Three statuses describe how a request measures up to a coverage criterion in the anthropics/healthcare Prior Authorization Review skill: MET, NOT_MET and INSUFFICIENT. The status is stored beside the criterion, its evidence, notes and a 0-100 confidence:

```json
{"criterion": "...", "status": "MET/NOT_MET/INSUFFICIENT", "evidence": [...], "notes": "...", "confidence": 0-100}
```

The Medicare coverage policy behind those criteria is captured through `policy_id`, `policy_title`, `policy_type` (LCD/NCD), `contractor` and `covered_indications`. Both records live in `waypoints/assessment.json`, under `criteria_evaluation` and `policy` respectively.